**Decision guide: where will a changed conversation history show up on the Claude API?**

Suppose your code sometimes edits a conversation after Claude has produced `thinking` blocks in it. Such blocks can fail the prefix check, the API's test that the content before a thinking block is unchanged. How you hear about the failure depends on the kind of call and on `thinking.block_binding.prefix_mismatch_behavior`.

| Call | Setting | What a failed prefix check produces |
|---|---|---|
| Message Batches item | unset | Never the 400 error |
| Message Batches item | `"error"` | The item resolves as `errored` |
| Token counting on the Claude API | accepts the setting | Can return the 400 "bound to a different conversation" error |

*You want batch work to flag altered histories.* Set `"error"` on each item you care about. An item with a block that fails the check then ends up `errored`, which gives you a clear set of conversations to investigate.

*You are tempted to treat a batch without errors as proof.* That inference doesn't hold for items that omit the setting. Those items can't receive the 400 error about a different conversation, so its absence says nothing about their histories.

*You count tokens before sending work.* Be ready to handle the 400 at the counting step. On the Claude API, counting can reject a conversation with the same error as a Messages request, even if that conversation is headed for a batch item that leaves the setting unset and would never see it.

*You need to know exactly which blocks were dropped.* Token counting can't tell you, since it returns no `input_transformations` array. A Messages request sent with the beta header `anthropic-beta: thinking-binding-controls-2026-08-01` returns that array beside `usage`, with each dropped block's `path` and `reason`.